**Q: A reviewer on my team says that running Managed Agents custom tools on our backend means hosting a callback URL that strangers could hit. True?**

No. Handling custom tool calls host-side in Claude Managed Agents does not expose a public endpoint. Your orchestrator, the process that drives the session, already holds the SSE event stream open with your Anthropic API key, and the `agent.custom_tool_use` request arrives on that stream. The answer, a `user.custom_tool_result` event, goes back via `events.send()` under the same key.

In both directions the orchestrator acts as a client, not a server, so nothing unauthenticated is listening on your side. There's no callback URL to host for this pattern.